**Q: How do I force SSO in an app that my users reach by signing in with Claude?**

Use that app's admin settings. For organizations on Claude Team and Enterprise plans, requiring single sign-on (SSO) in another app is handled in the app itself. Your Claude SSO requirement keeps working for Claude: if you require SSO, users still log in to Claude through it, and signing in to other apps with Claude (in beta) doesn't get around that. Claude's owner controls don't let you turn the feature off or limit which apps people sign in to, so for each app where you want SSO enforced, go to that app's settings.